Anthropic's Claude changelog entry of September 16, 2026, titled "Ask for designs, decks, and docs in any conversation" and labeled Beta, introduced a way to request visual and written work from Claude without leaving a chat. A user can ask for a design, a deck, or a document in any conversation, or start from the Artifacts tab. Once the piece exists, there are two ways to change it: ask Claude to make the edits, or edit it directly.